The USAFacts Government Data Connector, a Claude marketplace listing that links Claude to government data, says that it delivers answers "centered in real data from dozens of federal sources." Its listing names three examples of those sources: the Census Bureau, BLS and Treasury. It also says that the connector supplies added context alongside the figures, which is meant to help Claude interpret the numbers and explain them.